The OAuth consent screen for QuickDesign's MCP server appears while a user connects QuickDesign to claude.ai as a custom connector. It lists the requested scopes, meaning the permissions the connector asks for, as "Search Spy Brands library, view ads, look up models / costs, list your designs". Spy Brands is QuickDesign's competitor ad library. The screen then asks the user to choose Allow or Deny.